**Q: We just barred a customer from our product and want their Claude API user profile to show it. Marking them blocked will also change their standing in Anthropic's programs, won't it?**

It won't. `UserProfileExternalUserAccountStatus` records only your platform's decision about the entity's account, as your platform states it. The statuses that Anthropic itself reports for the profile, such as its status in a program, are Anthropic's decisions and do not change with it.

The type has three values. The first is `active`. The second, `suspended`, applies when the platform has restricted the account and may restore it. The third, `blocked`, applies when the platform has barred the account, which is the case you describe.